What does a Claude Managed Agents (beta) client actually execute? In the TypeScript reference loop, it runs only its own custom tools, and only with an `allow` state. For the other two call types, `agent.tool_use` and `agent.mcp_tool_use`, it does nothing beyond replying to an `ask`. An unrecognized permission fails safe instead of running the tool: outside `ask`, `allow`, `deny` and `closed`, the step rejects with `Not running ${call.id}: its permission is ${state}` and the process ends with exit code 1. The event type that can lead to execution is `agent.custom_tool_use`.